Two colleagues at a genealogy service disagree about how much family correspondence fits into a million tokens. One remembers three quarters of a million words, the other barely over half a million, and their upload limit depends on the answer.

Both are right, for different Claude models. A tokenizer is what splits text into tokens, and Claude's current tokenizer was introduced with Claude Opus 4.7. On it, 1M tokens holds roughly 555k words, or 2.5M Unicode characters. Models that came before it fit about 750k words in 1M tokens. As a smaller reference point, 200k tokens is roughly 150k words.

A 600k-word collection would thus be within the estimate for an older-tokenizer model with a 1M-token window, yet over the estimate for a current-tokenizer model. The upload limit should depend on the model, and these figures are approximations.